**Q: I assumed `!fast` in Claude Tag was purely a speed toggle that leaves the model alone. Our thread is on Sonnet. Is that right?**

No. Fast mode, the faster-output option with a higher cost per token, runs on Opus models, so `@Claude !fast` can change the model of the session (the conversation Claude is running there) as well as its speed.

What happens depends on the starting model. A session already on an Opus model stays on that model. A session on another model, such as your Sonnet thread in Slack, gets switched to the newest Opus model you can use.

One condition applies in both cases: replies only get faster if that particular Opus version supports fast mode.